**`client.beta.agents.archive` and `archived_at`**

`client.beta.agents.archive` is the Python SDK method that archives an agent in Claude Managed Agents (beta), which makes the agent permanently read-only. It takes the agent's ID, and the response sets `archived_at` to the archive timestamp. Here `agent` is an existing agent:

```python
archived = client.beta.agents.archive(agent.id)

print(f"Archived at: {archived.archived_at.isoformat()}")
```

The Java and PHP SDKs name the field `archivedAt`, and the C# and Go SDKs name it `ArchivedAt`.